**Q: Our router moves a conversation between Claude models partway through. Do I need logic to add and strip `block_binding` at each hop?**

Often you don't. `block_binding` is the object inside `thinking` that controls preserved-thinking enforcement, and under the beta header `thinking-binding-controls-2026-08-01` the Claude API accepts it wherever the request's `thinking` type allows it. It can therefore stay in place across a switch, provided every model in the route accepts it with the type you send. Check the types on each hop: Claude Sonnet 5.5's `"between_tools"` rejects `block_binding`, and `"disabled"` plus `block_binding` is a 400 on every model. On models that run the check, send it with `adaptive`.